**A chat ID I fetched from the Compliance API last month now returns a 404 saying the chat wasn't found. Will it come back?**

Most likely not. When a 404 message names a resource or resource type, the ID in the path doesn't exist or has already been deleted, and Compliance API deletes are permanent. For an ID that used to work, the usual cause is a Compliance API delete call or a retention policy. With a file or artifact, a user might instead have deleted its chat in claude.ai.

Normally you remove the ID from your queue. Some 404s mean something else, including a bare `Not found`, `Local sessions are not available.`, messages of a `pending` remote session, and files or projects in the new projects experience.